**We run Claude Haiku 4.5 and Claude Sonnet 4.6 side by side on Google's managed offering. Can I size prompts the same way for both?**

No, their context windows differ. On Claude Models on Google Cloud (Google managed), Claude 4.6 and later models have a 1M-token context window, and Claude Sonnet 4.6 falls in that group. Claude Mythos Preview, a research preview offered to invited customers, also has 1M tokens. Other Claude models have a 200k-token window, which is the figure for Claude Haiku 4.5.

Tokens aren't the only ceiling. Agent Platform limits request payloads to 30 MB, and large documents or many images might reach that limit before the token limit.